Kwame, an intern at a trivia game studio, has a prompt template in one file and a list of test questions in another. His lead asked him to "get the answers," and he is tempted to try only the first question and call it done.

His task is step 3 of the prompt evaluation workflow taught in the Claude Academy course on Claude with Amazon Bedrock: feeding the evaluation dataset, his list of sample inputs, through Claude. Each record is merged with the template to form a complete prompt. In this Python template, the question fills the `{question}` placeholder:

```python
prompt = f"""
Please answer the user's question:

{question}
"""
```

He sends the completed prompt to Claude, collects the response, and repeats for every record in the dataset. In the course's example, "What's 2+2?" comes back as "2 + 2 = 4". The collected responses then go to a grader for scoring.